**Scope and role both count when unblocking a stalled Terraform run**

Two things must be true before a stalled run over service accounts or federation resources proceeds on the Claude API. The credential needs `org:admin`, and the user or service account behind it needs the admin organization role; the scope alone falls short. Put the credential on the specific Anthropic Terraform provider block that manages those resources, then repeat the command. This is the remedy when Terraform stops with "Cannot tell whether the resource exists".